**Worked example: an egress allowlist that never takes effect in Claude Code**

An admin wants local Claude Code sessions sandboxed and limited to approved websites. The admin uses an MDM profile to turn on the sandbox with `sandbox.enabled`, and puts the list of approved sites, `sandbox.network.allowedDomains`, in a managed settings file. With default behavior the allowlist never applies, and Claude Code gives no warning. Anthropic's enterprise guide to securing coding agents (November 23, 2026) uses this case to explain how settings sources are ranked.

**The cause.** Managed settings reach a session in three ways: server-managed settings from the Claude admin console, an MDM or OS-level policy, and a managed settings file. The priority order is:

1. Server-managed settings
2. MDM or OS policy
3. Managed settings files
4. The HKCU registry

By default, Claude Code uses the first source that has a policy key and ignores the rest, apart from a few keys read from every admin source. Here the MDM profile outranks the file.

**The fix.** Setting `managedSourcesBehavior` to "merge" combines the admin sources.

**What remains open.** Even once applied, both settings are baselines. Developers can add sites to `sandbox.network.allowedDomains` until `allowManagedDomainsOnly` makes only the admin's list count. To forbid running without the sandbox and forbid unsandboxed retries, the admin adds `failIfUnavailable` and `allowUnsandboxedCommands: false`. The site list covers shell commands, so the WebFetch tool needs its own permission rules.

Neither the MDM profile nor the file affects Anthropic-hosted cloud sessions, which only server-managed settings reach.